**Q: When I run the cookbook's ticket router, can I see why a ticket went to a given team, or is the choice hidden?**

The choice is visible for each ticket. The Python `route` function in the Claude Cookbook recipe "Basic workflows" (December 19, 2024) prints three things before it returns the specialized prompt's response: the available routes, a "Routing Analysis" holding the model's reasoning, and the "Selected route". These are the print calls:

```python
print(f"\nAvailable routes: {list(routes.keys())}")
print("Routing Analysis:")
print(reasoning)
print(f"\nSelected route: {route_key}")
```

Here `routes` is the dictionary of team prompts. `reasoning` and `route_key` are extracted from the `<reasoning>` and `<selection>` XML tags that the selector prompt asks the model to fill. The function is sample code, not production code.